**Choosing the model for a starting subagent or teammate**

To pick the model that a new agent starts on, a Claude Code mod spreads the event object `e`, adds a `model` value, and hands the result to the hook's `next` argument:

```js
next({ ...e, model })
```

This doesn't change a fork, which stays on the model of its parent. The event to hook comes before an agent team teammate starts and before most, though not all, subagents start, and its name is `agent.spawn`.